Sometimes a Python program that uses Claude Managed Agents has to run with one particular key that the code supplies itself. For that case alone, the Anthropic SDK's client constructor takes the key through the keyword `api_key`. The default remains the no-argument constructor, which reads `ANTHROPIC_API_KEY`, `ANTHROPIC_AUTH_TOKEN` or an `ant auth login` profile.

```python
import anthropic

# Only when a specific key must be injected
client = anthropic.Anthropic(api_key="your-api-key")
```